**Why a freshly cloned repository's MCP servers stay pending in Claude Code**

A repository you just cloned cannot approve its own MCP (Model Context Protocol) servers. Until you run `claude` in the folder and accept the workspace trust dialog, these commands read `.mcp.json` approvals only from settings files that aren't checked into the repository:

```bash
claude mcp list
claude mcp get <name>
```

As a result, a server shows `⏸ Pending approval` and gets no connection or health check, even though the repository ships an approval. The committed settings being disregarded are `enableAllProjectMcpServers` and `enabledMcpjsonServers` in the project's `.claude/settings.json`.